The following delegation instruction suits Claude Opus 5, which hands work to subagents (helper agents) more readily than prior models. It reserves delegation for big parallel work and keeps the number of spawned agents down. It applies when the harness supports subagents.

```text
Delegate to a subagent only for large tasks that are genuinely independent and parallelizable, such as a wide multi-file investigation. Do not delegate work you can finish yourself in a handful of tool calls, and do not use subagents to verify or double-check your own work. If one subagent can complete the task, use one rather than several, and keep spawn counts low.
```